`request` and `response` are the Transcript fields that carry one message's prompt and Claude's reply, in the Messages API's format, for reviewers of a Safety Case (an investigation request) in Enterprise Frontier Safeguards (beta). `response` can be `null`. The copy is not exact: Anthropic removes thinking blocks and redacts MCP server tokens, and an image or a document can appear as a placeholder. To locate a Transcript, read `object_key` in the Safety Case file.